To see how Claude responds to a prompt, a developer needs input to run it on; for a customer support prompt, that could be an inbound message from a customer. The Anthropic Console offers two ways to get it. Test cases can be typed in by hand, or Claude can produce the prompt's input variables itself. The second route is the test case generation feature, which Anthropic introduced as new in its July 9, 2024 announcement.